**Q: We cap stack size tightly on our servers. Is there a minimum for Claude Desktop SSH remote sessions?**

Yes. With Claude Desktop 18.57950.2 or later, a Linux or macOS host needs a stack limit of at least 540 KB. The host is the machine that users connect to over SSH, where Claude Desktop runs its remote server and the Claude Code engine.

If your servers set the stack limit below 540 KB, raise it to that value or higher before users on Claude Desktop 18.57950.2 or later connect. The 540 KB figure is a requirement for Linux and macOS hosts; the version in the condition is Claude Desktop's.